**The layout of the new Organization settings menu in Claude**

Organization settings in Claude is getting a new menu on Team and Enterprise plans. The update affects navigation. An organization's settings keep their values, permissions remain as they were, and saved links do not change.

The new menu is built from sections, which are named groups of related pages. There are five of them: Organization, Spend, People, Products, and Library. The fifth name varies, and in some organizations Library is labeled Plugins or Libraries. To see the pages inside a section, you select the section's name.

Each person's view of the sections depends on earlier access. You see only the pages that you had before the menu changed, so the new grouping does not reveal pages that were previously unavailable to you.

One section shares its name with the settings area as a whole. The Organization section collects pages that concern the entire organization, including these:

- Organization and access
- Data and privacy
- Capabilities
- API
- Git providers

That list is not complete, because other organization-wide pages belong to the same section.

Home is a page that only some organizations have. Where it exists, the new menu positions it above the sections, so a person reading the menu from the top meets Home first and the five section names after it.